The `agent_with_overrides` form lets a Claude Managed Agents session depart from its agent's configuration. It is supplied in the `agent` field of `sessions.create` (`client.beta.sessions.create` in the TypeScript SDK) and can replace `model`, `system` or `tools`. Its reach ends with the session it was passed to. Any session created without it takes those three settings from the agent object, and the agent has to exist beforehand in either case.